The Model Context Protocol, abbreviated MCP, gives AI systems two abilities. They can access external resources in a standardized manner, and they can maintain consistent context across interactions. On the Claude API, MCP-compatible tools and services become usable through the MCP connector, which connects to MCP servers from the Messages API. The connector is available in beta.